**So I have usage credits on and money in my balance, but Claude is still showing the message about approaching my limit. Did it cut me off anyway?**

It hasn't, as long as credits are enabled and funds are available. On paid Claude plans (Pro, Max and Ultra), a notification appears as you near your session limit or one of your weekly limits. That notice can still be on screen at the moment your usage moves over to usage credits, the pay-as-you-go billing that applies beyond included limits, which makes it look like a block. Send your next request: it goes through on credits, and the notification changes to "Now using credits."